A consultant belongs to three Claude Platform organizations, and only one of them is able to link to a developer's app. Having a single valid choice doesn't guarantee that the choice step is skipped. During approval for Linked billing (Claude API, beta), the consultant can still get a screen that shows the linkable organization along with the two that can't link. That screen is **Select an organization**.